**I keep the books and don't write code. Our ledger has one figure for Claude API spend, and I need to check it against what Anthropic billed. What should I ask the developers for?**

Ask them for cost data from Anthropic's reporting APIs. Cost reconciliation, meaning matching internal records with Anthropic billing, is one of the uses of the Usage and Cost API for finance and accounting teams. It provides your organization's historical cost data through `/v1/organizations/cost_report`.

Your developers will need Admin API credentials. This API is legacy and is supported for Claude Console organizations, and it isn't available to Claude Enterprise organizations. If they are building the integration from scratch, they should use the Usage and Cost Analytics API, which is in beta.